**An internal tool of ours may only issue `GET` requests. How much of the threads API in Claude Managed Agents can it reach?**

Four of the five operations. Session threads in Claude Managed Agents (beta) are per-subagent event streams in multiagent sessions, and their endpoints are these:

```
GET  /v1/sessions/{session_id}/threads                      ListThreads
GET  /v1/sessions/{session_id}/threads/{thread_id}          GetThread
GET  /v1/sessions/{session_id}/threads/{thread_id}/events   ListThreadEvents
GET  /v1/sessions/{session_id}/threads/{thread_id}/stream   StreamThreadEvents
POST /v1/sessions/{session_id}/threads/{thread_id}/archive  ArchiveThread
```

Your tool can list threads, retrieve one, read a thread's past events and stream a thread over server-sent events (SSE). ArchiveThread is the only one out of reach, because it uses `POST`. ListThreads and ListThreadEvents are paginated, and every call needs `anthropic-beta: managed-agents-2026-04-01`.